An empty assistant turn after repeating an identical `curl` request against the Chat SDK × Claude Managed Agents quickstart has a simple remedy: give every request its own fresh message `id`. Browser traffic avoids the problem because `useChat` always generates a new one. The empty reply comes from deduplication, in which IDs that were already processed are recognized through the state adapter of Vercel's Chat SDK.